`modernize-preflight <name> [target-stack] [--source <path>]` is the command in the Code Modernization plugin for Claude Code that checks whether the environment is ready. It proves that a build works on the code, finds missing source, and asks five questions only a person can answer: is this the whole system or a slice, can it build and test here, is there custom build tooling, has anyone tried before, and is anything off limits. The plugin's README advises bringing an engineer who knows how the system is built and run for these first questions.